**Forking a session when a project is on V2**

A developer maintaining TypeScript Agent SDK 0.2.x code who wants to fork a session will not find that ability in the `send()`/`stream()` style of the V2 session API. Session forking is done with the `forkSession` option, and that option requires the V1 SDK, whose entry point is `query()`. Some advanced streaming input patterns are in the same position and also need V1. These gaps exist because V2, an experimental interface removed in 0.3.142, did not cover the full V1 feature set.